**Do I need Claude Code for plugins? Do my users? I'd hate to send non-developers to a terminal.**

Your users don't need it. Claude Code, Anthropic's command-line coding tool, isn't required for using plugins, which also work on claude.ai, in the desktop and mobile apps, and in Cowork. As the builder, you will want it, because most of the tooling for building and checking a plugin lives there. Claude Code validates your plugin folder with `claude plugin validate`, runs evals with `claude plugin eval`, and loads a plugin from a local folder with `claude --plugin-dir` so that you can try it before pushing. Install Claude Code first if you don't have it yet.